A rejected MCP server gets a new name, and an MCP connector setup gets pinned tool lists (beta), when an application switches to Claude Opus 5.6. These Messages API steps apply from Claude Sonnet 5 or 5.5 and from Claude Opus 4.1, 4.5, 4.6, 4.7, 4.8, 5, or 5.5. The same code needs a path for output that fails its schema if it relies on structured outputs or strict tools. Its output schemas and strict tools must also lose nonstandard keywords, one of which is `nullable`.